**Q: Order of operations for a measured Claude API latency search? Short version please.**

There are seven stages, run in this order for each workload:

1. Agree the plan: levers in, levers out and why, budget, cost limit.
2. Run the baseline (the current setup), write down five decision rules, and price the plan with the final re-run held back.
3. Measure caching, then sweep model x effort x thinking together.
4. Measure every other change once, then try combinations of them on the best configurations from the sweep.
5. Choose two results: the best at no more than today's cost, and the best within the cost limit.
6. Remove each kept change once to get its share.
7. Re-run both results in a fresh pass and report those numbers.

The method assumes an eval covering the workload and an approved measuring budget.